When a request reaches Claude uninspected because no verdict was obtained, a Claude Enterprise organization using Inference hooks may get a per-request log entry. That happens under one combination only: **Enforce verdicts** on, with **Mode** at **Allow the request**. Failures under **Shadow mode** or **Block the request** are not logged one by one. In the Activity Feed entry, a failure on Anthropic's side is labeled `internal_error`, a timeout is labeled `endpoint_timeout`, and every other problem in calling the AI security server is labeled `endpoint_error`.